**`tools` holds more than the computer entry**

`tools` is the array in a Claude API request that lists what Claude may call, and it is also the mechanism for extending computer use. Next to the `computer_toolset_20260801` entry you can list the bash tool, the text editor tool, or definitions of custom tools that you wrote yourself. All three kinds are added the same way, as further entries in that one array. One naming limit applies: none of the added tools may be named `computer`.